**Proposal & eSign Proposals - Automations.app: an overview**

"Proposal & eSign Proposals - Automations.app" is a plugin listed in the Claude marketplace. Its maker is Automations.app. The listing describes a plugin for the written side of client work: it writes business proposals and marketing proposals, drafts contracts and client documents, and prepares them for e-signature. The listing adds three tasks around signing. The plugin plans signature fields and signing order, reviews signed PDFs, and identifies when eIDAS requirements need a closer look.

In the marketplace, the plugin's developer tier is Verified. Verified plugins come from developers whose identity Anthropic has verified, so the label is a statement about the developer behind the plugin.

Six named components are included:

1. `contracts-and-client-documents`
2. `creative-and-digital-proposals`
3. `esign-proposals-and-documents`
4. `events-and-field-services-proposals`
5. `marketing-proposals`
6. `pricing-and-proposal-options`

The names fall into two groups. Three components write proposals for a particular kind of service: `creative-and-digital-proposals`, `events-and-field-services-proposals` and `marketing-proposals`. The other three are defined by a task instead of a service area: `pricing-and-proposal-options` deals with pricing, `contracts-and-client-documents` with contracts and related documents, and `esign-proposals-and-documents` with electronic signing. The listing page offers an "Add to Claude" link for the plugin.